**Resending the same summary on every turn**

*Q: Hi all! After Claude auto-summarizes my long chat, I pass that summary back with each new request. It feels wasteful. Is there a way to hook it into prompt caching?*

There is. Threshold compaction (Messages API beta, header `compact-2026-01-12`) returns the summary in a `compaction` block, and that block accepts a `cache_control` breakpoint. Add it inside the `assistant` message when you send the block back:

```json
{
  "role": "assistant",
  "content": [
    {
      "type": "compaction",
      "content": "[summary text]",
      "cache_control": { "type": "ephemeral" }
    },
    { "type": "text", "text": "Based on our conversation..." }
  ]
}
```

The summarized content is then cached for later requests. A second breakpoint at the end of your system prompt keeps that prompt cached separately, so it remains valid when the next compaction produces a new summary.